Does a harness built for an older model still need its extra checking stage once it runs Claude Opus 5? It does not, because Claude Opus 5 checks what it produces without being told to. A harness (the code that runs the model as an agent) that adds separate verification steps piles more checking on top, and so does a prompt that demands a final verification step or a verifying subagent. The result is over-verification. Taking out both the instructions and the scaffolding wastes fewer tokens and leaves quality unchanged.